**Our integration tests spin up services with Docker. I saw `docker` among the sandbox tools, so I can port them unchanged?**

Don't assume so. In Claude Managed Agents (beta) `cloud` sandboxes, `docker` is included for container management with limited availability. Try the exact container operations your tests depend on inside the sandbox before building the agent's workflow on them.

Depending on which services you containerize, you may be able to do without Docker. The sandbox has PostgreSQL 16 and Redis 7 servers installed directly, though neither is running by default, so the agent has to start them. The limited availability of `docker` describes `cloud` environments on Anthropic-managed infrastructure; what a self-hosted sandbox can do with containers depends on what your worker provides.